MCP tunnel setup, the setup component that a Claude Enterprise tunnel install runs, records the tunnel domain and the tunnel ID the first time it executes. It cannot check whether the domain is right. When either stored value is wrong, a dedicated correction procedure applies, and its steps are followed in order. Research preview tunnels in claude.ai can use that procedure only on release 3.0.0 or later.